**Distributing shared SSH connections to a team**

An administrator who wants everyone on a team to see the same SSH connections in the Claude Desktop environment selector can deploy them through managed settings, which Desktop reads from a single managed source by default. Team members may choose one of these connections and give it a **Worktree folder** of their own. Deleting it or changing any other field in the app isn't possible. The key that carries these connections, also valid in user settings, is `sshConfigs`.